The Norton plugin is an entry in the Claude marketplace that carries the tagline "Verify scams from web & email". According to Norton's listing, the plugin brings real-time, AI-powered scam detection directly into a user's conversations with Claude. The listing also says that this detection is backed by the Norton Genie AI assistant.